**Why a request to a Bedrock session may wait and then fail**

A request to a Managed Agents session on Amazon Bedrock can pause while the sandbox comes up and then fail because the sandbox never started. That can happen in sessions that have neither an S3 resource nor an S3 skills folder. The cause is that sending events to a session without a running sandbox triggers an attempt to start one, unless every event in the request is a `user.interrupt`. This behavior belongs to the beta Send Events endpoint, `POST /anthropic/v1/sessions/{session_id}/events`.